A research computing engineer supports two labs that design protein binders. One lab owns a workstation with a GPU, the other submits work to a shared cluster, and he needs to know where each piece of the work will execute. Binder-gauntlet, from Anthropic's `anthropics/life-sciences` repository, covers both cases. On a GPU machine, called Route A, each GPU step is one tool run in the working folder. On a cluster, called Route B, each GPU step is one batch job, as `cluster/README.md` describes, and the working folder is `/work` inside the job. CPU steps run wherever Claude Code runs. Paths are relative to the working folder on either route. For record keeping he tells both labs the same thing: every script written for a step goes under `jobs/`, with its log beside it.